**How large a skill saved from Claude Code can be**

Up to 2,000 files and 100 MB, measured unpacked, became the allowance for a skill saved to a Claude account on January 6, 2027. Claude Code 2.1.361 set those figures in place of a ceiling of 200 files and 30 MB. The limits apply to saving done from the `/skills` command.